Every month, Devon, who writes small scripts for a family bookkeeping business, assembles budget workbooks cell by cell and fixes broken totals by hand. He would prefer to say what the sheet should contain.

The Anthropic-managed `xlsx` skill, a beta Claude Skill requested through `client.beta.messages.create` in Python together with the code execution tool, does the Excel-specific formatting and formulas on its own. Devon's part is a plain-language description. The Claude Cookbook tutorial "Introduction to Claude Skills" (October 14, 2025) lists income and expense amounts for a monthly budget and then asks in the same prompt:

```text
Include:
1. Formulas to calculate total income and total expenses
2. A formula for net savings (income - expenses)
3. Format currency values properly
4. Add a simple column chart showing income vs expenses
5. Use professional formatting with headers
```

No spreadsheet formula syntax appears in that request.